**Continuing an answer that stopped partway**

Devraj, a graduate student in history, asked Claude to outline ten chapters of his thesis on river trade. Claude's answer ended after chapter six. He had been starting over each time with the same question and hoping for a longer reply.

For responses from Claude that are too brief or only partially complete, Anthropic recommends a different approach: when writing the next prompt, give Claude both the previous prompt and the response it produced, so that it can pick up where it left off. Devraj's follow-up message therefore had three parts:

```text
My previous prompt: [the original request for a ten-chapter outline]
Your previous response: [the outline of chapters one to six]
Please continue from where this response stopped.
```

Both earlier pieces go in, the question as well as the unfinished answer.